`keybindings.json` controls part of the keyboard behavior in Claude Code agent view, the research-preview screen opened with `claude agents` for managing background sessions. The agent view shortcuts that have an action in the `Agents` context follow what that file sets. `Ctrl+G`, which opens the dispatch prompt in your `$VISUAL` or `$EDITOR`, follows the file too, but through a different context: the `chat:externalEditor` binding in the `Chat` context.